**Can a Claude Code cloud session reach the whole internet?**

Not by default. In Anthropic-hosted Claude Code cloud environments, the virtual machine (VM) that runs the session has limited network access out of the box. You can configure that access further in two ways: disable it, or allow only specific domains that you choose.

This holds for Anthropic-hosted environments only. When an organization routes its cloud sessions to a self-hosted environment, the sessions run on the organization's own infrastructure, and network egress is that deployment's responsibility to control.